**A default workspace with per-call overrides in PHP**

An application may want one workspace as its default across the Claude API PHP SDK, including tool runner requests and Managed Agents methods, while sending an occasional call to another workspace. The override is simple, since `workspaceID:` on a call takes precedence over the client-wide value. The default, relevant for keys not scoped to one workspace, comes from a request-modifying function registered under `'middleware'` in `requestOptions:` that adds the `anthropic-workspace-id` header whenever a request doesn't already carry it.